Mei leads a research team with its own workspace. She asks to reactivate a disabled Claude API key for a returning contractor, and the request fails with status 400. She assumes the whole company has run out of room for keys.

The error code tells a narrower story. In the body returned by the Claude API's Enable API Key endpoint, `POST /v1/organizations/api_keys/{api_key_id}/enable`, the field `error.details.error_code` reads `workspace_api_key_limit_exceeded`. The endpoint returns that code with HTTP status 400 when the workspace has reached its limit of active API keys.

An organization-wide cap would have produced a different code, `org_api_key_limit_exceeded`, under the same 400 status. Because the two share a status, Mei needs the code itself to know that the limit she hit belongs to the workspace.